After code has been moved to a newer Claude model, some checks remain for the developer: typically integration tests, any prompts that govern length, and fresh cost and rate limit baselines. A closing checklist names these items, and it follows a series of edits that each came with a description and a reason. Both the running explanation and the final checklist come from `/claude-api migrate`, the migration subcommand of the `claude-api` skill bundled with Claude Code.